Postiz, the Claude Code plugin for social media automation, includes three posting features among its key capabilities. Multi-platform posting sends content to more than one platform with a single command. Threaded posts pair a post with follow-up comments, and they support per-comment media, meaning media attached to an individual comment. Scheduled publishing sets when a post goes out by means of a precise timestamp.